**Q: I'm about to build a skill by chatting with Claude. Should I just describe my process, or is it worth handing over some of my real files too?**

Hand over the files if you have them. When you create a skill (a reusable playbook for a workflow) through conversation with Claude, upload any materials that show your approach. Useful ones include templates you use, examples of work you're proud of, brand guidelines you follow, and data files you reference. You can also mention any connected tools that Claude should use. For a quarterly business review skill, for instance, you might upload your usual template and a past review you consider strong, then name the connected tool Claude should draw on.